Evaluating what AI produces, using AI to write product requirements and acceptance tests, and the 4D Framework along with the builder's toolkit are the subjects to review before taking the quiz that concludes the Claude Academy course AI Fluency for Builders. A learner preparing for it can work through those areas, since the 8 questions of the final quiz come back to them.